After a configuration cleanup, a game studio's dialogue generator starts getting 400 errors from the Claude API. The only edit was to two model names: one for the model writing the lines, one for the model it consults.

The request uses the advisor tool, a beta, server-side tool that involves two roles. The executor is the top-level model of the request. The advisor is the model set on the tool. The advisor must be greater than or equal to (>=) the executor, and invalid pairs return 400, so the first thing to check is which name sits in which field.

A valid arrangement in the Go SDK looks like this:

```go
Model: "claude-sonnet-5-6", // executor
Tools: []anthropic.BetaToolUnionParam{
    {OfAdvisorTool20260301: &anthropic.BetaAdvisorTool20260301Param{
        Model: "claude-opus-5-6", // advisor
    }},
},
```

These fields belong to `anthropic.BetaMessageNewParams`, whose `Betas` list must include `anthropic.AnthropicBetaAdvisorTool2026_03_01`.